# Four mistaken assumptions about `mcp_toolset`

Developers new to the MCP connector (beta, Claude Messages API) tend to guess wrong about several behaviors. The connector links Claude to remote Model Context Protocol servers listed in `mcp_servers`, and an `mcp_toolset` in `tools` configures a server's tools.

**"A server can be split across two toolsets, or listed now and configured later."** Neither passes validation. Every server in `mcp_servers` needs exactly one toolset pointing at it, so zero and two both break the rule.

**"The API catches a tool name in `configs` that doesn't exist."** It lets the name through. The keys of `configs` are tool names, each paired with a configuration object, and unknown keys are allowed because servers can change what they offer.

**"A per-tool entry replaces the defaults entirely."** Settings merge one field at a time. Consider this toolset:

```json
{
  "type": "mcp_toolset",
  "mcp_server_name": "google-calendar-mcp",
  "default_config": {"defer_loading": true},
  "configs": {"search_events": {"enabled": false}}
}
```

The `search_events` entry mentions only `enabled`, so that tool is disabled and still picks up `defer_loading: true` from `default_config`. All remaining tools are enabled through the system default and also carry `defer_loading: true`, which withholds a tool's description from the model initially.

**"Fixing the name in `mcp_servers` is the whole fix for a naming error."** On Claude Opus 5.6 and Claude Sonnet 5.6, the server name check also covers `mcp_tool_use` blocks, the response blocks that record an MCP tool call, when you send them back in the conversation. An empty, overlong or unsupported name there produces a 400 with error code `mcp_server_name_invalid`, and the message spells out the limits. The migration guides for those two models explain how to rename a server in a running conversation.